**Am I right that `environments/webhook-demo.yaml` in claude-quickstarts is basically a queue, and that my provider pulls the work from it?**

Yes, that is how it works. In the `managed-agents/self-hosted-sandboxes/webhook-demo/` directory of anthropics/claude-quickstarts, `environments/webhook-demo.yaml` declares the self-hosted environment, and that environment is a work queue which the provider you deploy drains. In these demos a self-hosted environment is a queue rather than a sandbox template. The provider can be any of the webhook-started ones: `cloudflare-containers/`, `cloudflare-worker/`, `daytona/`, `modal/` or `vercel/`. They share this one environment declaration, just as they share the demo agent in `agents/webhook-demo.md`.